A company runs a ticket-tagging service that returns short labels for incoming support emails. After swapping `claude-opus-4-8` for `claude-fable-5-2`, the team sees more output tokens on the bill, although the labels are as short as before and the request never mentions thinking.

The default differs between the two models. On Claude Opus 4.8, thinking is off unless the request asks for it. On Claude Fable 5.2, a Messages API request with no `thinking` field runs with adaptive thinking, in which the model determines when and how much to think. Those thinking tokens are billed as output tokens.

Two settings need review. First, `max_tokens` covers thinking plus response text, so a limit sized for a short label should be revisited. Second, the `effort` parameter controls how deeply the model thinks, so the team should lower `effort` on this workload to get less thinking.